`BOControllerError_NO_ONE_HAS_BEEN_ASSIGNED` has the value 6 among the breakout room error codes of the Zoom Windows Meeting SDK. It means that breakout rooms cannot start because no users are assigned. In the error table of the Zoom plugin's breakout rooms example, the entry after it is `BOControllerError_UNKNOWN`, which has the value 100 and stands for an unknown error.